The "switch to a CA that setup added" repair applies to MCP tunnels in Claude Enterprise when two conditions hold together. The install worked before, and an Owner (Owner or Primary Owner) finds under **Certificates** on the tunnel's page that the setup component added a new certificate authority (CA). That combination means the CA the install had stored was lost, so the repair moves the install onto the CA that setup added. Research preview tunnels in claude.ai can use this repair only on release 3.0.0 or later.